**Q: Am I right that my MCP app's tools will still work in a host that can't render widgets?**

Yes, provided your tool handler returns meaningful text or JSON. Anthropic's `build-mcp-app` skill, from the `mcp-server-dev` plugin, describes widgets as optional at runtime. A tool points to its widget through `_meta.ui`, and hosts that don't support the apps surface (the feature that renders widgets inline in chat) ignore that field and render the tool's text content normally. Because the handler already returns the widget's data, degradation is automatic, and Claude sees the data directly instead of via the widget. The skill suggests confirming this by running the tool in a host without the apps surface, or in MCP Inspector, and checking that the text content degrades gracefully.